**Q: My IAM role for Claude Platform on AWS has `AnthropicFullAccess` attached. Need anything extra to see Access Transparency events?**

No additional IAM permissions are needed. Reading Access Transparency events (records of Anthropic personnel viewing your content) on Claude Platform on AWS takes two permissions, and `AnthropicFullAccess` includes both. `UpdateComplianceSettings` lets you switch the **Compliance API** toggle, and `ListComplianceActivities` lets you read the Activity Feed where the events arrive.

The policy doesn't flip the toggle for you, though. Sign in to the Claude Console from the AWS Console with the Admin role, open the Compliance page at https://platform.claude.com/data-controls/compliance, and turn on the **Compliance API** toggle. After that, read the feed. Events can be read only while the Compliance API is on.